**Q: Experienced digital pathology user here. Does Owkin's Pathology Explorer in Claude expose any cell-to-cell proximity or TIL metrics?**

Both are there. For proximity, Pathology Explorer (reached in Claude through the Owkin connector) provides:

```
average_co_occurrence_{cell_type}_{cell_type2}_rad_20.0um
```

This value is the average co-occurrence of nuclei from the two named cell types within a 20-micrometer radius. Note the limit: it is offered for a selection of biologically relevant cell-cell interactions, so don't assume that every pairing is present.

For tumor-infiltrating lymphocytes (TILs), the model calculates `tils_diffusivity`. That metric quantifies the diffusivity of tumor-infiltrating lymphocytes for the slide.